Pulling billable diagnosis codes out of a clinician's notes, in the manner a professional coder assembles a claim, is the job of one skill in the anthropics/healthcare GitHub repository. Certified coder review is still needed when it is used, and the billing provider keeps final responsibility for the claim, because the skill only assists the coding workflow. It is the ICD-10-CM Coding Skill, found under `skills/icd10-cm` in the Claude for Healthcare plugin.